The `cors` block on an OpenTelemetry Collector's OTLP HTTP receiver is what you configure so that the collector answers browser CORS preflights from Claude for M365, whose add-ins export from each user's browser. Run that collector yourself, point the add-in at it, and have it forward to your backend. Managed OTLP ingest endpoints such as Grafana Cloud are built for server-to-server export and generally do not answer those preflights. Your collector makes the authenticated call to the backend, so no credential needs to appear in export headers that reach every signed-in user's browser.